Under "Accuracy Indicators," the `/explore-data` skill from the data analyst plugin in Anthropic's knowledge-work-plugins repository names five red flags that suggest accuracy issues:

- Placeholder values: 0, -1, 999999, "N/A", "TBD", "test", "xxx".
- Default values: a suspiciously high frequency of a single value.
- Stale data: updated_at shows no recent changes in an active system.
- Impossible values: ages > 150, dates in the far future, negative durations.
- Round number bias: all values end in 0 or 5, which suggests estimation rather than measurement.